Sessions in Claude Managed Agents are stateful resources, and a session's transcript persists until the developer deletes it. Dreams, a research preview feature, read these past transcripts to curate an agent's memory store, and a dream never deletes or modifies its inputs. In terms of zero data retention (ZDR), dreams are not eligible. Self-hosted Managed Agents under Legacy ZDR are the exception to that status.